**How does Claude figure out which of my functions to call, and what to do with it? It never sees my source code.**

It leans heavily on each tool's `description`. In Claude API tool use, that text is how Claude understands both when a tool applies and how to use it, so write it in detail. State the conditions that should trigger a call as well as what the tool does, and describe every property in `input_schema` too:

```json
{
  "name": "search_recipes",
  "description": "Search the recipe catalog by main ingredient. Call this when the user asks what to cook or names an ingredient they want to use. Pass one ingredient per call.",
  "input_schema": {
    "type": "object",
    "properties": {
      "ingredient": {
        "type": "string",
        "description": "A single ingredient, e.g., chickpeas"
      }
    },
    "required": ["ingredient"]
  }
}
```

Here the second sentence of the description covers when, and the third covers how.